Suppose a Claude Code mod draws nothing while Claude is idle by handing the drawing event on with `next(e)`, and a test under `claude plugin test` mounts it. The outcome depends on the version. From v2.1.321, the mount works with nothing extra registered. On earlier Claude Code versions it fails with `no implementation for ui.render`, and the cure is a stub, meaning a stand-in for Claude Code's answer, registered with `on` under the name `ui.render`.